By turn twenty, a session in a board-game design assistant carries a lot of Claude's earlier reasoning about rule balance, and it is paid for again as input on each request. Should the developer keep that reasoning more cheaply or throw it away?

Claude Platform supports both choices for thinking blocks, the parts of a response that hold the reasoning. Prompt caching keeps them: earlier turns, thinking included, are billed at the cache read rate, which differs by model. The thinking settings need to stay the same between requests so that the cache keeps matching. Thinking block clearing discards them: blocks from earlier turns are removed, Claude no longer has that reasoning, and the cache misses from the first cleared block onward.

Because new rules build on earlier balance decisions, caching with fixed thinking settings suits this assistant. Clearing fits when the old reasoning is no longer needed.